The Compliance API's Activity Feed, which returns activity events from across an organization, is readable in a Claude Console organization with a Console Admin API key. A token with the `org:admin` scope can't read it. The key must also be created after the Compliance API has been enabled. Any key made earlier has no access to the feed and needs to be replaced with a new one.